**Six needs and the MCP extensions that address them**

Interactive HTML interfaces inside a conversation come from MCP Apps. Machine-to-machine auth is handled by OAuth Client Credentials, and centralized access control through an enterprise identity provider by Enterprise-Managed Authorization. Discovering and reading skills is the job of Skills over MCP. Long-running asynchronous operations use Tasks, and subscriptions to upstream events use Events. These are the six official Model Context Protocol (MCP) extensions whose client support is recorded in the Extension Support Matrix.